EUDR compliance is a plugin listed in the Claude marketplace at claude.com/marketplace/plugins/eudr-compliance. EUDR stands for the EU Deforestation Regulation. According to its listing, the plugin does three jobs: it checks farm plots for forest loss after the regulation's cut-off, it finds missing Article 9 information for each supplier, and it prepares a signed Annex II Due Diligence Statement.